**Is Claude API automatic caching smart enough to notice which parts of my prompt are stable and split them up?**

It doesn't split anything. The top-level `cache_control` field produces exactly one breakpoint, on the last cacheable block. A prompt made of sections that change on different schedules has several stability boundaries, meaning points where slower-changing content gives way to faster-changing content, and one breakpoint can't cover them all.

Take a prompt whose tools never change, whose context updates daily, and whose conversation changes every turn. That prompt needs explicit `cache_control` markers at its boundaries. A request has 4 breakpoint slots to spend. Caching is a prefix match and the render order is `tools`, then `system`, then `messages`, so the stable content has to come physically before the volatile content.